**What's the date doing in `multiagent_20261001`? Is it a label I pick myself in my Terraform config?**

It isn't yours to choose. In the Anthropic Terraform provider, `multiagent_20261001` is a dated type name, and it's the one key of the object that an agent's `multiagent` argument takes. This type lets a Claude Managed Agents agent hand work to subagents, start workflow runs and consult an advisor model. Its three settings, `subagents`, `workflows` and `advisor`, go inside the dated object:

```hcl
resource "anthropic_beta_agent" "lead" {
  # other arguments

  multiagent = {
    multiagent_20261001 = {
      subagents = { enabled = { predefined_agents = [{ self = {} }] } }
      workflows = { disabled = {} }
    }
  }
}
```

Here `{ self = {} }` lets the agent delegate to copies of itself. `anthropic_beta_agent` calls a beta API.